Numbered footnotes in a finished trial-forecast report start out as short bracketed references in the draft, which the renderer then converts. Six forms are used: `[NCT…]`, `[PMID …]`, `[DOI …]`, `[URL …]`, `[guidance: …]` and `[registry: …]`. Anything fuller than the short form goes into an appendix. This citation convention is part of `prompts/STYLE_GUIDE.md`, the report style guide of the clinical-trial-forecast skill in Anthropic's anthropics/life-sciences GitHub repository.